**What the Claude Science desktop app changes on a computer**

An existing conda installation, R libraries and shell configuration aren't modified by the Claude Science desktop app, which has now closed. Its footprint is limited to a few places. Windows receives the app in `%LOCALAPPDATA%\Programs\ClaudeScience`, and that folder is added to the user PATH. Linux receives the `claude-science` command in `~/.local/bin`. User data sits in one folder in the home directory, named `%USERPROFILE%\.claude-science` on Windows and `~/.claude-science` on macOS and Linux.